Before letting her agents use Claude for help center writing, a support operations manager at a logistics firm wants to know what happens between the request and the finished draft.

The `/kb-article` skill in Anthropic's customer-support plugin lays out a four-step workflow. Step one is to understand the source material: Claude identifies the problem, the solution, who is affected, how common the issue is, and the best article type. Step two is to draft the article, following the template for that type along with the skill's searchability practices. Step three is to generate the article, presenting the draft with metadata such as title, category and tags, plus publishing notes. Step four is to offer next steps, such as adjusting the technical depth or drafting a companion article. An agent starts the whole sequence by typing `/kb-article` with a resolved issue, ticket reference, or topic description.